The manual streaming tool loop is a Claude API pattern in Python for code that does not use the SDK's tool runner (`client.beta.messages.tool_runner(...)`) and needs per-token streaming with tools. Each pass of a `while True` loop opens `client.messages.stream()`, iterates its events, and reads the accumulated message with `get_final_message()` before leaving the `with` block.

```python
while True:
    with client.messages.stream(
        model="claude-opus-5-6",
        max_tokens=64000,
        tools=tools,
        messages=messages,
    ) as stream:
        for event in stream:
            ...  # handle text and tool input events
        response = stream.get_final_message()
    ...  # check response.stop_reason, then run tools or break
```